Dmitri, a backend engineer, has read the main guide on connecting a Claude Code plugin to outside services, and it left him with deeper questions about sign-in flows and about calling the resulting tools from an agent.

The guide is the mcp-integration skill in the plugin-dev plugin, published in anthropics/claude-plugins-official, and it includes three reference files with detailed information on the Model Context Protocol (MCP):

- `references/server-types.md` is a deep dive on each server type.
- `references/authentication.md` covers authentication patterns and OAuth.
- `references/tool-usage.md` explains using MCP tools in commands and agents.

Dmitri's sign-in question belongs to `references/authentication.md`, and his agent question to `references/tool-usage.md`. The split reflects how the plugin-dev README describes its skills: they follow progressive disclosure, with lean core documentation backed by detailed references, working examples and utility scripts.